A wedding planner's assistant checks availability across dozens of venues, a search that runs for minutes. The client types "Actually, only outdoor places", and the chat stays silent until the search completes.

The assistant's loop for async tools on the Claude Messages API is stuck waiting. Such a loop should stop waiting as soon as the user sends a message, and it can be waiting in two places.

One is a hold: Claude called only the `wait` tool while a call was running, and the loop leaves that wait call unanswered until a result arrives or the time limit passes. The other comes after Claude ends its turn with a call still running, where Anthropic's Python tutorial waits up to 30 minutes. A user message should interrupt both. What to send next is covered by the async tools guidance under "Answer a wait call" and "Continue after Claude ends its turn".